**Before and after: the change Anthropic's nonprofit staff webinar describes**

The page for Anthropic's webinar "Claude for Nonprofits: A Staff Guide to Making Claude Useful on Day One" sets out a starting habit and an intended outcome. Both columns below report that page's claims.

| | Starting habit of most nonprofit staff on Claude | What the webinar says attendees reach |
|---|---|---|
| Method | Open a chat and paste something in | Use the Claude for Nonprofits skills, which are already in the account |
| Output | A decent but generic answer | A checked draft in the organization's voice, developed from a plan |
| Next move | Go back to doing the work by hand | Send one piece this week, and repeat one thing next week so it sticks |

The page traces the left-hand column to a gap in what Claude can see. Staff files, donor records and the knowledge in colleagues' heads contain the work that matters, and Claude can't see them yet.

For the right-hand column, the session's example is a GivingTuesday appeal, which the skills take from plan to draft. A grant report or a board update is said to follow the same pattern.

Two further takeaways involve the wider organization. Attendees are told they will leave knowing what their organization's AI use policy lets them put into Claude, and holding a short note for the person who manages their account.